# The change-request skill in Anthropic's Operations plugin

Anthropic's GitHub repository `anthropics/knowledge-work-plugins` contains an Operations plugin, designed primarily for Cowork, Anthropic's agentic desktop application, though it also works in Claude Code. One of its skills, defined in `operations/skills/change-request/SKILL.md`, produces a structured change management request that includes an impact analysis, a risk assessment and a rollback plan. A user invokes it by typing `/change-request` and then describing the change; the argument hint is `<change description>`.

The skill is intended for four situations. The first is proposing a change to a system or process that needs approval. The second is preparing a change record for review by a CAB, or change advisory board. The third is writing down risks and rollback steps ahead of a deployment, and the fourth is planning how stakeholders will be told about a rollout.

To build the request, Claude is told to apply a change management framework with four stages: assess, plan, execute and sustain.

The result is a markdown document. Its header gives the title, the requester, the date, a priority and a status. Priority is one of Critical, High, Medium or Low. Status is one of Draft, Pending Approval, Approved, In Progress or Complete. Eight sections follow in this order:

1. Description
2. Business Justification
3. Impact Analysis
4. Risk Assessment
5. Implementation Plan
6. Communication Plan
7. Rollback Plan
8. Approvals Required